After a change to a Claude-based classifier, the app might miss more of the cases it should catch while being correct more often on those it does flag, meaning recall was traded for precision. Its rate of wrongly flagging negatives, the false-positive rate, could shift too. The headline score can still go up through all of this, and nothing in it reveals the swap. That blind spot belongs to any lone summary figure, whether overall accuracy or a pass-rate.